The `{version}` path parameter in the Claude Enterprise Plugins API, as in `GET /v1/organizations/plugins/{plugin_id}/versions/{version}`, expects a plugin version ID with the `pluginver_` prefix. A value lacking that prefix returns `400`. The one exception is the literal `latest`, and only on endpoints that accept it: getting a version does, while downloading a version's files does not. A value that carries the prefix but identifies no version of that plugin returns `404`.